Aiko is building a live tutoring chat on the Claude API, where students lose patience if a reply is slow. A colleague sent her the Claude Cookbook guide "Cost Optimization on the Claude API" and suggested applying its checklist to make the app faster.

That guide answers a different question. Tuning for latency, meaning response time, involves a different set of tradeoffs from tuning for cost, and the guide does not cover it. At publication on August 9, 2026, its authors said they planned to cover latency in a follow-up cookbook.

Aiko can use the guide to lower her dollars per task, but she should not treat it as a speed checklist. Several of its techniques make responses slower in exchange for savings, most obviously the Batch API, `tool_search` deferral and code execution round-trips, so each of those needs a second look in an app where a student is waiting.